A support engineer receives a ticket that mentions an MCP tunnel by a friendly name, by a domain and by a string that begins with `tnl_`. He wants to pull up the tunnel's record through the Claude API and is unsure which of the three belongs in the URL.

The string beginning with `tnl_` is the one to use. The Get Tunnel endpoint, `GET /v1/tunnels/{tunnel_id}`, takes one path parameter, `tunnel_id`, a string holding the ID of the tunnel in the form `tnl_...`. He stores that string in the `TUNNEL_ID` shell variable and runs:

```bash
curl https://api.anthropic.com/v1/tunnels/$TUNNEL_ID \
    -H 'anthropic-version: 2026-10-21' \
    -H 'anthropic-beta: mcp-tunnels-2026-06-22' \
    -H "Authorization: Bearer $ANTHROPIC_API_KEY"
```

The `anthropic-beta` header is required. Get Tunnel is part of the Tunnels API, which is in research preview and may change without a deprecation period.